**Q: I'm new to calling native C++ from .NET. I heard the Zoom plugin's Windows skill links a wrapping guide that isn't tied to Zoom's SDK. Is that true, and what's in it?**

That is true. The video-sdk/windows skill, in the partner-built Zoom plugin in Anthropic's knowledge-work-plugins repository, links an 8-pattern guide to C++/CLI wrappers, which make a native C++ library usable from .NET. The skill heads it "C++/CLI Wrapper Patterns (Any Native Library → .NET)", so its stated scope goes beyond the Zoom Video SDK for Windows. The patterns that the skill names are `void*`, `gcroot<T^>`, Finalizer, Strings, Arrays, Threading and LockBits. That summary line has seven names, although the guide is described as covering eight. The full guide is in the skill's `examples/dotnet-winforms/README.md` file.